A laptop goes missing from a wine distributor's trade-show booth. Its disk held a backup of the `data/` directory from the install that links Claude to the distributor's cellar inventory, and the developer wonders whether swapping a token would be enough.

It would not be. That link is an MCP tunnel in Claude Enterprise, and the full compromise response, which shuts the tunnel down and replaces it, applies whenever one of these could have been exposed:

- Both a connect token and a setup token
- The private key of the certificate authority (CA) or of the server certificate
- The `mcp-tunnel` Secret or the `data/` directory, which can hold that private key

Possible exposure is the test, so the lost backup qualifies without proof that anyone opened it. An Owner begins with archiving the tunnel while the developer saves the logs.